**Worked example: tracing three members' limits in a Claude Enterprise organization**

Suppose a Claude Enterprise organization bills in USD, has an organization-wide default spend limit, and uses group-based limits. An admin calls the Spend Limits API endpoint `GET /v1/organizations/spend_limits/effective`. The response has a row for every current member, giving the effective spend limit (the limit that actually applies to that member), the period-to-date spend, and a `source` field naming the level that supplied the limit.

*Priya* has no per-user override, and her `source` reads `organization`. She inherits the organization-wide default. A member without an override can instead inherit from a group or from a seat tier, in which case `source` reads `rbac_group` or `seat_tier`.

*Marco's* `source` reads `rbac_group`, and his group's limit is $200. His group has ten people, yet they do not share $200 among them. A group limit is a per-member default, so each inheriting member is measured against their own spend. A colleague's heavy month takes nothing from Marco's allowance.

*Lena* needs more than her group's limit provides. The admin calls `POST /v1/organizations/spend_limits` to create a per-user override of $500. Her `source` now reads `user`, and she stays pinned at $500 whatever she would otherwise inherit. When her project ends, the admin calls `DELETE /v1/organizations/spend_limits/{spend_limit_id}` on the override, and she inherits the group's limit again. Had there been no limit to inherit at any level, the deletion would have left her unlimited.

Those four values (`user`, `seat_tier`, `rbac_group` and `organization`) are not a closed list. Scope types are an open set, so code that reads these rows should let an unrecognized value fall through instead of raising an error.